Separating Agent Skill failures from other bad requests in Python code for the Claude API can be done by inspecting the error message. If the word "skill" appears in it, run your Skill-specific handling; otherwise let the error propagate. The exception class involved is `anthropic.BadRequestError`, caught around a `client.messages.create` call that passes Skills and the code execution tool.

```python
try:
    response = client.messages.create(
        model="claude-opus-5-6",
        max_tokens=4096,
        container={"skills": [{"type": "custom", "skill_id": "skill_01AbCdEfGhIjKlMnOpQrStUv", "version": "latest"}]},
        messages=[{"role": "user", "content": "Use updated Skill"}],
        tools=[{"type": "code_execution_20250825", "name": "code_execution"}],
    )
except anthropic.BadRequestError as e:
    if "skill" not in str(e):
        raise
    print(f"Skill error: {e}")
```